Daniel is a data analyst at a logistics company that sets rules for how staff use Claude Code. This morning his prompts go unanswered, and the session prints:

```
Your organization's policy could not be read, so this session cannot run a turn.
```

He has started hunting through his own configuration for a typo.

The message is about the organization's policy. Claude Code couldn't read it, and as a result the session can't run a turn, meaning it won't process his request. The fix for a user in Daniel's position is to send the error to his organization's administrator, so he copies the line exactly as shown and passes it on. This holds whether he works in the Claude Code CLI, the Desktop app or a cloud session, since all three wrap the same CLI.